A lab's software developer, Ines, has a lead agent that farms out literature searches. When a worker goes silent, the lead messages it "are you still there?" and cannot tell a slow worker from a dead one.

The async subagents pattern in the Claude Cookbook recipe "Async multi-agent orchestration" (Anthropic Python SDK, asyncio) answers this with a custom `get_status` tool for the lead. It takes no input and reports each helper as active, idling, done or crashed. The values come from `hub.status`, the name-to-status dict on the recipe's shared message hub.

```python
{
    "name": "get_status",
    "description": "Status of every helper (active / idling / done / crashed).",
    "input_schema": {"type": "object", "properties": {}},
}

async def _status(block):
    return "\n".join(f"{n}: {s}" for n, s in hub.status.items() if n != "lead") or "(none)"
```

The result has one `name: status` line per helper, such as `helper1: active`. The lead itself is excluded, and the tool returns "(none)" when there are no helpers.